**Section 5.1 Inclusion Criteria (clinical-trial-protocol skill, Step 2)**

Section 5.1 of a protocol drafted with the clinical-trial-protocol skill, from Anthropic's anthropics/healthcare repository, holds the inclusion criteria: the conditions a person must meet to enroll. Step 2 of the skill directs Claude to write 10-15 of them, numbered and detailed. They cover diagnosis or disease, age, performance status, organ function and laboratory values, prior treatment, life expectancy if applicable, contraception, pregnancy testing, tissue or biomarker requirements if applicable, and consent and compliance. Another 3-5 criteria are specific to the disease or the intervention.